Linking Claude to the work apps that a person already uses is meant to be straightforward, according to Anthropic. Those apps expose their tools and data through servers that follow the Model Context Protocol, and a Claude user can connect to such servers instantly. Inside Claude, these MCP Servers are known as Connectors.